**Attaching workspaces to a federation rule in the Claude API**

To attach a workspace to a workload identity federation rule, or to check which workspaces the rule has, a Claude API caller appends `/workspaces` to the rule's path: `/v1/organizations/federation_rules/{federation_rule_id}/workspaces`. An `org:admin` OAuth access token is needed for either task, and an Admin API key cannot replace it. A `GET` on that path is List Federation Rule Workspaces, and a `POST` is Add Federation Rule Workspace.